To change or drop a setting for one backup model after its retry returns a 400 error, start from the field named in the error. Supply another value if the setting should be replaced on the retry, or `null` if it should be removed. Both edits go on that model's fallback entry in client-side fallback, Claude Platform's beta SDK middleware for retrying refusals. Streaming narrows this: in TypeScript, C#, Java and Ruby, `model` and `speed` are the only entry values a streamed request applies.